A team maintaining an appliance-repair chatbot on Claude Fable 5.1 has a style rule: every default should be written out in the request. One engineer hesitates, because the bot depends on caching a long manual and any request change might disturb it.

Spelling out the default is safe here. On a model that thinks by default, such as Claude Fable 5.1, sending this in a Messages API request is the same as leaving the `thinking` field out, for behavior and for caching:

```json
{
  "thinking": {"type": "adaptive"}
}
```

Either way the model uses adaptive thinking, where Claude determines whether and how much to think. The equivalence holds only for models that think by default. On Claude Opus 4.8, Opus 4.7, Opus 4.6, and Sonnet 4.6, an absent field means thinking is off, so adding `"adaptive"` turns it on.